**Q: I wrote a generic Go helper that accepts a `*pagination.PageCursor[T]`. It handles my user profile and external key lists, but the compiler rejects the API key list. What's different?**

The API key list uses another page type. In the Anthropic Go SDK (anthropic-sdk-go), `client.Organization.APIKeys.List` returns `*pagination.Page[anthropic.APIKey]`, which is not a `PageCursor`. The List methods for skill versions, user profiles, external keys and federation issuers all return `*pagination.PageCursor[...]` with their own element types: `anthropic.SkillVersion`, `anthropic.UserProfile`, `anthropic.ExternalKey` and `anthropic.FederationIssuer`. Your helper covers those four, and organization API keys need code written for `pagination.Page`.

```go
// client is your SDK client
// apiKeyQuery is an anthropic.OrganizationAPIKeyListParams
apiKeys, err := client.Organization.APIKeys.List(ctx, apiKeyQuery)
// apiKeys is *pagination.Page[anthropic.APIKey]

// externalKeyQuery is an anthropic.OrganizationExternalKeyListParams
externalKeys, err := client.Organization.ExternalKeys.List(ctx, externalKeyQuery)
// externalKeys is *pagination.PageCursor[anthropic.ExternalKey]
```